Six months ago a solo employment lawyer set up the Legal Builder Hub, the plugin in Anthropic's claude-for-legal GitHub repository that finds and installs community legal skills. Now she wants to alter a single preference. She has no wish to answer every setup question again, and she is uneasy about opening a configuration file and editing YAML by hand.

The plugin's `customize` skill covers this case. It changes one thing in an existing Builder Hub profile and leaves the full setup, called the cold-start interview, alone. She types:

```
/legal-builder-hub:customize
```

The command accepts an optional argument, which can be a section name or a description of the change she wants. For example:

```
/legal-builder-hub:customize update preferences
```